`ant profile activate` restores the profile that was active before you signed in to the Claude Platform `ant` CLI with `--profile`. Such a sign-in, for example as an admin who is adding a telemetry destination, makes the named profile the active one. From then on, SDK clients and `ant` commands that don't name a profile use it, unless `ANTHROPIC_API_KEY` is set. Run the command with the earlier profile's name, which the sign-in prints.